The judgment step of a minimal Claude API cost eval, a small frozen test set used to compare configurations, uses whichever method is cheapest for the workload. Three options exist: golden answers to diff each output against, a short rubric on which a person scores each output, or an automated checker. A checker can confirm that tests pass, that JSON validates or that required fields are present. A model-graded judge is acceptable when nothing cheaper exists, though its calls are themselves API spend that needs approval.